**Should I strip the YAML header and HTML comments out of MEMORY.md to stay under Claude Code's size cap? I got burned by that once.**

On v2.1.211 or later you don't need to. Claude Code removes YAML frontmatter and block-level HTML comments from `MEMORY.md`, the auto memory index, before loading it, and it measures only the content that loads. Those parts therefore count toward neither the 200-line limit nor the 25KB limit. What you ran into fits the older behavior: before v2.1.211, Claude Code measured the raw file, so frontmatter or comments could set off the over-limit error even though the loaded content fit. If the error appears on a newer version, the entries themselves are too long or too many, and those are what to trim.